Two colleagues compare setups. Tomás keeps a service in one clone and its client library in a second clone beside it, and he has been pasting library files into his prompts by hand. Mei works in one very large repository, launches Claude Code from its root, and wonders whether she should configure folder access as well.

Mei has nothing to do. Started from the repository root of a single large tree, Claude Code already has access to every file. Granting extra directories matters in two cases: when Claude Code starts from a subdirectory, and when a task spans multiple checkouts.

Tomás is in the second case. The mechanism that opens a sibling package also opens a separately checked-out repository, so he can use the `permissions.additionalDirectories` setting or pass the other clone at launch:

```bash
claude --add-dir ../client-library
```

Claude can then read and edit files in that checkout.